A freelance developer starts a long agent job on Friday afternoon and does not want to sit watching it. She would rather walk away and have her system told when the work finishes.

Webhooks in Claude Managed Agents serve this need. Anthropic introduced them at Code w/ Claude SF 2026 and described the sequence in its May 12, 2026 recap. First the developer defines an outcome, which is a rubric for what a good output looks like; a separate grader checks each result against it and sends the agent back to revise until it meets the bar. Once that outcome is defined, the developer can let the agent run and get notified by a webhook when it is done. The recap listed webhooks among four new features available to all developers on the Claude Platform.